An operations lead at an advertising agency is reviewing an add-on before his team uses it. He wants to see which of its functions look things up and which make or alter things, platform by platform.

The Opus Growth plugin's listing in the Claude marketplace names its tools, and many follow a create, edit and read pattern. Five full sets appear:

```
ai_server_create         ai_server_edit         ai_server_read
apple_ads_create         apple_ads_edit         apple_ads_read
business_profile_create  business_profile_edit  business_profile_read
chatgpt_ads_create       chatgpt_ads_edit       chatgpt_ads_read
google_ads_create        google_ads_edit        google_ads_read
```

AI Server is Opus Growth's own website hosting. The listed tools also include these four:

```
google_analytics_create  google_analytics_read
linkedin_ads_create      linkedin_ads_edit
```

Each name begins with the platform and ends with the action, so he can sort these tools by prefix or by suffix.